**Q: Has anyone at Mintlify gone on record about how their engineers feel about coding with Claude?**

Nick Khami, an engineering manager at the developer documentation platform Mintlify, is quoted in Anthropic's case study of the company. He said: "Everyone on our team is writing far more code using Claude than they are manually." Khami added that Mintlify's engineers found Claude the best for programming and that everyone preferred it to all the other models they had tried. The comparison is his own account of his team's experience, and it covers the models that Mintlify had tried.